**Support thread: a spawn script that worked on a laptop (self-hosted Claude Managed Agents)**

**Tomás:** I tried my own worker against the quickstart stack with `ant beta:worker poll`, and it ran fine. Can I leave that process running for the team?

**Ingrid:** No. That setup is only for a local experiment: one process holds the environment key and runs the tools of every session. Anything else on a self-hosted Claude Managed Agents server needs one container for each session, with `ant beta:worker run` inside it. The image has to meet the requirements for a custom sandbox image, and the container must not receive `ANTHROPIC_ENVIRONMENT_KEY`.

**Tomás:** I now have a spawn script that starts those containers. The worker inside can't contact the server. I pass this in:

```bash
ANTHROPIC_BASE_URL=http://127.0.0.1:8400
```

**Ingrid:** That's the address for workers on the machine that runs the quickstart stack. A session's container can't reach the server there. Replace it with an address that works from inside the container.

**Tomás:** Done. With the environment key removed, how does the worker authenticate? The self-hosted sandbox instructions set `ANTHROPIC_WORK_SECRET`.

**Ingrid:** You still use the work item's secret, which the server accepts for that single session, but you deliver it as a file. One way has three parts. Your script pipes the secret to the container's standard input. The container writes it to a file that only the container's user can read, and does so before launching the worker. `ANTHROPIC_WORK_SECRET_FILE` then holds that file's path.

**Tomás:** So the variable contains the path and not the secret?

**Ingrid:** Correct. The secret itself stays in the file.